Version 4.6 is the floor for Opus and Sonnet when a developer wants to choose where Claude inference runs. Nothing earlier from either family is listed, and an older model answers a request containing the geography parameter with a 400 error. An application staying on the 4 series therefore has four options: Claude Sonnet 4.6, Claude Opus 4.6, Claude Opus 4.7 or Claude Opus 4.8. Each supports `inference_geo`, the inference control in Claude Platform data residency.